**The agent installed several packages and generated files during its turn. Once the session stops working and waits for me, do I have to redo that setup?**

No, as long as you return within the retention window. Claude Managed Agents (beta) checkpoints the sandbox when a session goes idle, meaning the agent has stopped and is waiting for input. That checkpoint captures the sandbox's full state: the filesystem, the installed packages, and whatever files the agent created.

The limit is time. Sandbox state is kept for 30 days counted from when the sandbox was created, and a session resumed later than that gets a fresh sandbox.